Hye-jin asked Claude how to improve her protein purification yield and got a tidy list that could have come from any introductory textbook. The next day she explained her setup in detail, got a better answer, and then had to explain it all over again in a fresh chat.

The Claude Academy course AI Fluency for Scientists (beta) addresses both problems. It teaches that AIs tend to give generic answers unless they have context about your work. Its section "Give AI the context and goals it needs" shows what an AI has to know to be helpful and how to make that context persist between sessions. After it, Hye-jin would have an AI that already knows her research, her methods and her goals, along with five experiments to try with it.